Marcus runs a small investment newsletter and is prototyping an assistant over tech news. He pastes "act like an analyst" in front of every question and wonders where that instruction belongs.

The Claude Cookbook's Python RAG tutorial with Claude and MongoDB (March 6, 2024), which feeds retrieved articles to Claude, puts the role in the system prompt. This is the `system` parameter of `client.messages.create`, in a request to `claude-opus-5-5`:

```python
system="You are Venture Captital Tech Analyst with access to some tech company articles and information. You use the information you are given to provide advice.",
```

In the tutorial's sample output, Claude adopts that role with the words "As a venture capital tech analyst". It gives three reasons to consider Alibaba: investor endorsement, market position and growth potential. It also gives three risks: regulation, competition and geopolitical tensions. It warns that its information is based on limited data points.